# Design Note: Verifying Users When an MCP Server Has No Web Session

**Context.** Our Model Context Protocol (MCP) server uses URL mode elicitation, in which the server directs a user to an external URL for sensitive interactions. The server is not accessible via the web and cannot identify anyone by a session cookie. This note records the constraints that the 2026-07-28 MCP specification places on our design.

**The obligation remains.** A server in our position must use a different mechanism to confirm that the user who opens the elicitation URL is the same user for whom the elicitation was generated.

**Rejected: asking users who they are.** One proposal had the user state an email address, which the server would then accept as their identity. User identification supplied by the client can be forged, so servers **MUST NOT** rely on it without server verification. The specification's non-normative examples draw the line: accepting "I am joe@example.com" as authoritative is incorrect, while relying on MCP authorization to identify the user is correct. Servers **SHOULD** follow the MCP security best practices instead of trusting such claims.

**Required property: resilience to a modified URL.** Whatever we build, the mechanism for determining the user's identity **MUST** be resilient to attacks where an attacker can modify the elicitation URL. This rule covers all implementations, so it binds us just as it binds servers that have session cookies.

**Acceptance criteria for candidate mechanisms:**

1. It shows that the person opening the URL is the person for whom the elicitation was generated.
2. It never treats an unverified, client-provided identity as authoritative.
3. It still determines identity correctly when an attacker has altered the URL.